# Checklist: tests in a pull request to the `ant` CLI

Several rules in REVIEW.md, the review instructions of anthropics/anthropic-cli, bear on tests for the `ant` command-line tool for the Claude Platform. A "no" to any of the first five items below is reported as Important.

- [ ] Every behavior change comes with a test that fails before the change and passes after it.
- [ ] Any hand-written list of fields, variants or names that generated code also carries has a tripwire test, meaning a test that catches a missed member. The requirement applies where a missed member would cause a bug.
- [ ] A fix to logic that exists more than once reaches all the copies.
- [ ] Tests for a new or changed global flag set it in both positions, before the subcommand and after it.
- [ ] No file has been added to `unescapedOutputFiles` in `internal/termsafe/termsafe_test.go`.

The last item accompanies a rule on terminal output. Text from an agent session's events, an input file or any API field is Important when printed to the terminal without the `termsafe` package, `render.Escape`, `timeline.Sanitize` or `%q`.

One more repository rule concerns Go SDK param structs. Setting a constant field such as `Type` is Important when the SDK's doc comment says the field can be elided.

A test-related matter also appears among the things reviewers do not report. A test that uses `t.Setenv` or the package-level `Command` can go without `t.Parallel()`, and the omission draws no finding.